**Claude said it built my dashboard, but the preview looks bare. No filters, no little charts. Did it fail?**

A bare preview doesn't mean it failed. For a spreadsheet Claude has created, the chat preview displays only the basic structure of the data, enough to give you a sense of the content. The rest lives in the file itself. Download it and open it, and that is where you can see the formatting and typography, the frozen headers, the clickable filter on each column, and the small trend charts. Check the opened file before asking Claude to redo anything, since the features you think are missing can't be judged from the preview.